Amara put `auto_open.default_on` in her Claude for M365 manifest so that Claude for Excel, PowerPoint, and Word would stop marking files to reopen Claude automatically. It works for most staff, but one department's files still get marked.

The cause is replacement. The slug lives in the `disabled_features` key, and a list returned by a bootstrap endpoint (the service at `bootstrap_url`) or by the organization's own Entra claims replaces the manifest's list. Amara's endpoint returns `["thumbs"]` for that department, so she lists the slug there too, as in every source that returns the key:

```json
["thumbs", "auto_open.default_on"]
```

The Enterprise Admin Console can't set this slug. If she turns off any other feature there, the console's list replaces the manifest's `disabled_features` for members who sign in to the organization, and the slug no longer applies to them.